**Two Engineers, One Shift: Boris Cherny and Niklas Gustavsson Compared**

Near the end of their Office Hours conversation, Boris Cherny of Anthropic, who created Claude Code, and Niklas Gustavsson, Chief Architect and VP of Engineering at Spotify, each described how AI coding agents had changed their own work.

**What runs in the background.** Cherny said his time has moved away from implementation because Claude Code handles it in the background while he does other things. Gustavsson described a similar arrangement: five agents working in the background, and a way of interacting with them that differs a great deal from his working style of a year or two earlier.

**What fills the time.** For Cherny, the freed hours went to thinking about what comes next, talking to customers, and prototyping. The amount of prototyping surprised him; it was much more than he had expected, some of it for external products and some for internal automations. Asked how the change had gone for him, Gustavsson said it had been similar and turned to his company. Spotify, he said, was investing heavily in prototyping for both engineers and non-engineers, since Claude and comparable tools allow anyone to state an idea in natural language and have Claude go implement it.

**What worried Gustavsson.** Gustavsson also spoke about a personal concern. He enjoys hard problems enough to take up competitive programming at times in his free hours, and he had feared that the new way of working would remove that mental challenge. He concluded that he had been mistaken. Solving problems is what he enjoys, he said, and how he goes about solving them proved not to be the most critical part for him.